**How to Configure, Build and Check a v1 Node/TypeScript MCP Server**

These steps follow the quality checklist in the Node/TypeScript guide of the mcp-builder skill (anthropics/skills repository). That guide applies to v1 of `@modelcontextprotocol/sdk`, so use it only when a project already depends on v1, and use the v2 guide for a new server.

1. Name the server in the format `{service}-mcp-server`, lowercase with hyphens. The guide's examples include `github-mcp-server` and `jira-mcp-server`. The name is passed when the server is initialized:

```typescript
const server = new McpServer({
  name: "service-mcp-server",
  version: "1.0.0"
});
```

2. List all necessary dependencies in package.json, and configure the main entry point as dist/index.js.

3. Turn on strict mode in tsconfig.json, and define a TypeScript interface for each data structure the server uses.

4. Run the build. The build script has to produce working JavaScript in the dist/ directory, and the command must complete without errors:

```bash
npm run build
```

5. Confirm that dist/index.js was created and is executable, then check that the server runs:

```bash
node dist/index.js --help
```

6. Verify that all imports resolve correctly.

7. Make sample tool calls and check that they work as expected.

The guide says to ensure that `npm run build` succeeds before considering the implementation complete.